A "75% plus" improvement in how frequently pull requests were made, attributed directly to AI tooling, was one signal of return on AI investment. A second was the share of pull requests counted as AI-authored, which the speaker thought had reached 73%. Both numbers refer to Spotify and were reported by Niklas Gustavsson in his Office Hours interview with Boris Cherny, the creator of Claude Code. Gustavsson added that Spotify also wanted to connect such metrics to user value and revenue.